The `supplier-selection` skill, part of Anthropic's StockPilot workshop, rescales two inputs before any supplier is scored. Price and lead time are min-max normalized across the candidate suppliers onto the range [0,1], with 0 as the best value. Reliability gets no such treatment, since it already lies on [0,1], and for that field a higher value is better.